Who builds the URL decides who encodes project tags in a Claude Platform usage or cost report. With the SDK or the `ant` CLI, the tool encodes keys and values, and the developer supplies them as they are:

```json
{"claude_project": {"team": ["R&D"]}}
```

A developer who types the Usage and Cost Analytics API URL directly must URL-encode it instead: spaces and special characters like `+` or `&` in a value, and `+` or `=` in a key. Project tag reporting is in beta (`analytics-usage-cost-2026-08-24`).